**`GET /v1/messages/batches/{message_batch_id}`**

Retrieve a Message Batch is the Claude API beta endpoint shown below. A Message Batch is a batch of Message creation requests. The endpoint is idempotent and can be used to poll for the batch's completion. To access the results, a client makes a request to the `results_url` field in the response.

```
GET /v1/messages/batches/{message_batch_id}
```